**How much thinking to delete after scrubbing a conversation**

The first place the removed text appeared sets the cutoff. After taking a secret, personal data, or injected instructions out of a Claude API conversation on a preserved thinking model like Claude Sonnet 5.6, all reasoning blocks past that point go, and text in `system` or `tools` means none survive. You can't inspect or modify them, and each might echo the text. Claude proceeds without the deleted reasoning. The block types to delete are `thinking` and `redacted_thinking`; sending `"drop_block"` would leave them in your stored history.